**Q: My understanding is that Anthropic's customer-research skill trusts official docs more than CRM notes. Correct?**

Yes. The customer-research skill in Anthropic's customer-support plugin sorts information sources into five tiers and rates each one. Tier 1, which holds official internal docs, the knowledge base and policies, is rated High. Claude is told to trust that material unless it is clearly outdated, which means checking dates. CRM records sit in Tier 2 together with support tickets and meeting notes, and that tier is rated Medium-High, one step lower, because such records may be subjective or incomplete. An official policy document therefore outranks an account note, provided the document is not clearly out of date.